Public reachability over HTTPS is the condition for having Anthropic read a SPIFFE trust domain's OIDC discovery document. The endpoint's URL also has to satisfy Anthropic's URL field constraints. In a SPIRE deployment, the OIDC Discovery Provider serves as this endpoint, and it must be deployed and publicly reachable before workloads can federate with the Claude API this way. This way of registering a federation issuer in Workload Identity Federation is called `discovery` mode.